After adding live progress lines to a customer support bot, a developer sees 400 errors from requests to Claude Sonnet 4.6 on Amazon Bedrock's `bedrock-runtime` endpoint. The requests worked before he added a beta header and changed the thinking display.

He turned on thinking titles, the beta feature that streams short status lines while Claude thinks. It requires the `thinking-display-titles-2026-12-01` header. On `bedrock-runtime`, titles are listed as beta for Claude Opus 4.6, Opus 4.5, Sonnet 4.6 and Haiku 4.5, but with a caveat: Claude 4.6 and earlier models might reject the header with a 400 error.

When that happens, the fix is to omit the header and set `thinking.display` to a value other than `"titles"`. Dropping only the header won't help, because `"titles"` without it also returns a 400. Claude Sonnet 5.6 is among the models listed for this endpoint without the caveat.